Verification is how agents check their work before responding. According to Delba de Oliveira's July 22, 2026 article on Claude Code, Claude already does some of it by observing the deterministic signals in a codebase, including type checkers, linters, tests and runtime errors. Whatever Claude can't infer becomes the steps a developer takes manually to check a feature. Those steps can be transformed into verification loops, iterative processes in which Claude checks the work and attempts to fix it.